**User hit cancel mid-job. What do I do with the running call?**

*Claude Messages API, async tools. Test run still marked running. I'm dropping the conversation for now.*

Ask one question first: can you still deliver what the call actually produced? If you can, send that real outcome as the call's later `tool_result`. If you can't, close the call by writing a `tool_result` for the same `tool_use_id` with `status` set to `"failed"`.

The reason is that an async call, meaning one you first answered with `status: "running"`, stays running in the conversation until another result says otherwise. Should the conversation be sent again later, Claude might wait for a result that will never come. The `failed` result tells Claude that the call is over.